**`OrganizationRateLimit` and the response shape**

`OrganizationRateLimit` is the object type of the items in `data`, the array returned by the Claude API's `GET /v1/organizations/rate_limits`. There is one item for each rate-limit group. An item has five fields: `type` (always `rate_limit`), `id`, `group`, `limits` and `models`. Next to `data` sits `next_page`, the pagination cursor.

```json
{
  "data": [
    {
      "id": "id",
      "group": {
        "id": "id",
        "display_name": "display_name",
        "type": "model_group"
      },
      "limits": [
        {
          "type": "type",
          "value": 0
        }
      ],
      "models": [
        "string"
      ],
      "type": "rate_limit"
    }
  ],
  "next_page": "next_page"
}
```